When an AI coding agent is looking for a guide, an example or a best practice on GraphQL, GraphOS, schema design or deployment, it can query across Apollo's documentation to locate the relevant material. The tool for this is Docs Search, whose tool name is ApolloDocsSearch. It ships as part of Apollo GraphOS Tools, the MCP server that the Claude marketplace lists as "GraphOS MCP Tools".